A landscaping contractor keeps customer records in one system, while her business partner set up a second one last spring. She wants a single call list for Monday and wonders whether her assistant should simply pull names from both.

Anthropic's Small Business plugin, in the GitHub repository anthropics/knowledge-work-plugins, says no. Its shared file `small-business/shared/crm-of-record.md` sets the "one CRM of record" rule, where a CRM is the system that holds contacts, leads and deals. The rule is the same one the plugin applies to the ledger: "a business has one CRM, and skills read it — not two blended together."

The file gives a practical reason. Two merged CRMs produce duplicate contacts, double-counted pipeline, and a call list with the same person on it twice. For the contractor, the plugin's skills would build Monday's list from one of her two systems only.